A developer who needs to see which files are stored for use with Claude, look up one of them, or remove one uses the list, retrieve, and delete operations of the Claude Files API. That same API handles the rest of a file's life cycle: the initial upload, references by `file_id` inside Messages requests, and downloads of outputs produced by the code execution tool or by skills.